A developer at a veterinary clinic chain builds a settings form where staff can retitle the notebook their booking agent keeps. Some people submit an empty box, and others paste text containing line breaks and tabs. She needs validation rules for the field.

The notebook is a memory store, a named container for agent memories in the Claude API. Her form calls the beta Update a Memory Store endpoint, `POST /v1/memory_stores/{memory_store_id}`, whose `name` body parameter is an optional string or null. A new name must be 1 to 255 characters long and must contain no control characters.

So the form should reject empty input, cap the length at 255 and strip control characters before sending:

```json
{ "name": "northside-bookings" }
```

Sessions created after the rename use the new name for the store's directory under `/mnt/memory/`.